**`BetaGoogleManagedStorageControl` and its params**

`BetaGoogleManagedStorageControl` represents the customer-owned storage control in the beta Google-managed data controls API for Claude on Google Cloud's Agent Platform. It has a disabled and an enabled variant. `BetaGoogleManagedStorageControlParams` says how to set the `storage` control, with a matching pair. Each union is discriminated by `type`:

```
BetaGoogleManagedStorageControl = BetaGoogleManagedStorageDisabled or BetaGoogleManagedStorageEnabled

BetaGoogleManagedStorageControlParams = BetaGoogleManagedStorageDisabledParams or BetaGoogleManagedStorageEnabledParams
```